**Where the `efs-2026-10-01` beta name is used**

The beta name `efs-2026-10-01` appears in the `anthropic-beta` header, which holds an array of beta names, in Anthropic's example requests for fetching an External Storage (a bucket in the organization's own cloud account). Those requests also carry an API version, although the version header is optional:

```bash
-H 'anthropic-version: 2026-10-21' \
-H 'anthropic-beta: efs-2026-10-01'
```

The operation these headers accompany is Get External Storage in the Claude API's beta organization API.